**Bash tool: division of labor between Claude and the application**

The bash tool (`bash_20250124`) on Claude Platform is a client tool, meaning the work of execution belongs to the developer's application. Claude's part ends at choosing a command and naming it in a `tool_use` block. From there the application takes over: it runs the command in a bash session that it owns, inside the developer's own environment, and hands the output back in a `tool_result` block. At no point does Claude execute the command itself.